**Why a tool result is not sent alone**

Sending Claude only the output of a function is not enough in the Claude API. The earlier parts of the exchange must travel with it: the question the user asked, the tool use block Claude sent to request the function, and the rest of the conversation so far. The new tool result block, carrying the function's output, is added to the end of that history. The complete history plus the tool result makes up the required messages of the follow-up request in the tool use workflow.